**What Verified means for a newsletter plugin on the Claude marketplace**

When Anthropic has verified the identity of a plugin's developer, the Claude marketplace shows that plugin with the developer tier called Verified. A person who wants to know whether the developer of a plugin has been identified can read this field on the listing. One plugin that holds the Verified tier is Tinysend, the plugin for tinysend newsletters.